An HR partner has been shown plenty of productivity charts about AI coding tools. What she has not seen is anything on how employees feel about their work afterward, and that is the question her leadership will put to her.

Anthropic's case study on Gumroad, a remote-first e-commerce platform for digital creators, touches on it. The case study says the impact of adopting Claude extends beyond productivity gains, and that Gumroad has seen increased job satisfaction. It ties the increase to two changes: team members expand their skills, and they contribute more directly to product development. Customer support staff, for example, began shipping features and fixing bugs. The case study states the satisfaction finding in words, without a figure, so she should present it as a reported observation about Gumroad.